**Shared permission rules and renamed tools in Claude Code**

For consistency, Claude Code renamed several tools on April 25, 2025, so that Read replaced View and LS replaced LSTool, among others. The release was version 0.2.82, which also introduced support for `--disallowedTools`. Sharing permission rules across a project had been possible since April 17, 2025, when version 0.2.67 allowed those rules to be saved in the file `.claude/settings.json`.